A bootstrap server response and the Linux managed file both take Claude Desktop on third-party (3P) model settings as plain JSON, such as:

```json
{
  "inferenceModels": [
    { "name": "claude-sonnet-5", "maxEffort": "high" }
  ],
  "defaultModelEffort": "medium",
  "alwaysStartWithDefaultModel": true
}
```

A macOS profile and the Windows registry use a different form. For those two, the same values have to be encoded as the Value types section of the Claude Desktop on 3P documentation describes.